**Suppose every signature is fine but the feed contradicts itself, say one event showing up at two positions. Would `axt-verify` catch that?**

Yes. For the Access Transparency transparency log (in beta), these inconsistencies all end in exit status `1`, a verification failure:

* An event inside the run's window differs from what an earlier run recorded: different leaf bytes, a different index, or no index where it had one.
* The same activity `id` appears at two indices, or twice at one index with different content, within one run or one `events FILE` input.
* An inclusion proof comes back for a `leaf_index` other than the one requested.
* An event is still pending (beyond the latest checkpoint) 24 hours after the run first saw it.

Keep the state file and output, and report the failure to Anthropic as a security finding.